`temperature`, `top_p`, and `top_k` are sampling parameters, and Claude Opus 4.8 restricted all three at its launch on May 28, 2026. Giving any one of them a non-default value caused the request to return a 400 error. The rule was not new with this model, because Claude Opus 4.7 behaved the same way. The Claude Opus 4.8 migration guide covered the details.